**Q: I've built RTMS for Zoom meetings before and now need it for the Video SDK. My understanding is that the setup differs but the WebSocket part stays the same. Correct?**

Correct. Once connected, the WebSocket protocol for a Zoom Video SDK session is identical to the one for meetings, according to the RTMS webhooks reference in the Zoom plugin of Anthropic's knowledge-work-plugins repository.

The differences come before that point. Video SDK RTMS authenticates with the SDK Key/Secret, not with an OAuth Client ID/Secret. It also requires a Video SDK App in Zoom Marketplace rather than a General App, which is the app type used for meetings and webinars. In addition, Video SDK payloads identify the session by `session_id` instead of `meeting_uuid`.